**My understanding is that the Protocol Foundation step in the clinical-trial-protocol skill creates a fresh file for its output instead of adding to an existing draft. Is that right?**

Yes. Step 2 (Clinical Protocol Foundation) of the clinical-trial-protocol skill in Anthropic's anthropics/healthcare repository writes the foundation, meaning the title page plus Sections 1-6, to a waypoint file that it creates new. A waypoint is one of the files the skill saves as it moves through its steps. To get there, the subskill first reads the intervention metadata and the clinical research summary, then reads the NIH template and shared guidance. It next generates a formal title page with regulatory identifiers and synthesizes intervention-specific content for Sections 1-6. After writing the foundation, it also creates a protocol metadata tracking file.